Support for the fifth spec release of the Model Context Protocol (MCP) was rolling out across Claude products as of July 28, 2026, the date of Anthropic's Claude changelog announcement. The spec release itself, which brought a stateless core, a versioned extensions framework and hardened authorization, was already live on that date.